In one week, a nursing instructor has three jobs for Claude: talking through a lesson idea, rewording one sentence on a quiz, and converting a crowded scanned textbook page into slides and handouts. She usually leaves the model picker wherever it was.

Each job suits a different family of Claude models. Sonnet models are the everyday choice for drafting, planning and back-and-forth on an idea, which covers the lesson discussion. Haiku models are the quick option for a fast answer or a simple rewrite, such as the quiz sentence. Opus models are built for tasks that need close reading and a finished file at the end.

Her third job has a dense page image as input and a set of documents as output, so she sets the picker to Opus 5.5 in Claude Cowork.